Prompt caching in the Claude API requires stable content to physically precede volatile content in the rendered prompt. The check is that rendered order matches stability order. A timestamp interpolated into the system prompt header fails that check: it makes everything after it uncacheable, regardless of any `cache_control` markers (cache breakpoints) placed further along in the prompt.